Rolling out Claude Code telemetry to every user can be done centrally by an administrator. The same OpenTelemetry variables a developer would export in a shell, covering the enable switch, exporters, protocol, endpoint, and headers, are written as JSON keys instead. They belong under `env` in Claude Code's managed settings file.

```json
{
  "env": {
    "CLAUDE_CODE_ENABLE_TELEMETRY": "1",
    "OTEL_METRICS_EXPORTER": "otlp",
    "OTEL_LOGS_EXPORTER": "otlp",
    "OTEL_EXPORTER_OTLP_PROTOCOL": "grpc",
    "OTEL_EXPORTER_OTLP_ENDPOINT": "https://collector.example.com:4317",
    "OTEL_EXPORTER_OTLP_HEADERS": "Authorization=Bearer example-token"
  }
}
```